While reviewing a junior colleague's pull request for a new video call page, a senior engineer spots the Zoom secret pasted into a browser script so the page can sign its own session tokens. She wants a short list of rules to send back with the rejection.

The Zoom plugin's pre-built video UI guide gives five security best practices for apps built on the Zoom Video SDK UI Toolkit. First, never expose the Video SDK Secret in frontend code. Second, always generate the JWT, the signed token used to join a session, on the server using that secret. Third, set an appropriate JWT expiration; 1-2 hours is typical. Fourth, validate the user's identity before generating a token. Fifth, use HTTPS for production deployments. The fix is a backend endpoint that signs the token with `process.env.ZOOM_VIDEO_SDK_SECRET` and returns only the signature to the browser.